**Pending approvals and required handlers with async tools**

An approval in a Claude Managed Agents (beta) session with async tools applies to the single tool call that waits for it. The agent's other work proceeds in the meantime, so an unanswered approval is not a dependable way to pause the agent. A client for such a session also needs full coverage: a handler for every custom tool that the agent has, and a handler for every call that can require confirmation through `user.tool_confirmation`.